**Q: So once my backend has the access token from the install flow, the Zoom App just pops open in Zoom by itself, right?**

Not by itself. After the Web OAuth token exchange during a Zoom App's initial install, your backend has another step. The Zoom Apps architecture reference in the partner-built Zoom plugin (Anthropic's knowledge-work-plugins repository) says the backend must get a deeplink, a URL that opens the app in Zoom. It requests one from Zoom's `/v2/zoomapp/deeplink` endpoint using the access token, then redirects the user to that URL. The Zoom client opens and loads your frontend URL in its embedded browser. The app is ready once the frontend calls `zoomSdk.config({...})` from the `@zoom/appssdk` SDK.